**Questions from members moving to Claude Science in Claude**

*Where do I pick the work to bring over from the standalone Claude Science app?*
Go to claude.ai/move-claude-science on the computer where you used the app, and choose what to add. On Team and Enterprise, your admin may need to allow this first.

*I used an individual plan before my team had its plan. Can that work come too?*
It can if it is stored on that computer, because work from another organization or account can be included. Some organizations' work, however, can't be added to another organization.

*Do I need to buy anything?*
No. Claude Science (beta) in Claude is still included in your plan. With Pro, Max, or Ultra, it shares the limits that cover the rest of Claude, and usage credits behave as before. On Team, it shares those limits too, and your organization's extra usage settings still apply. Enterprise usage is billed as before, under existing usage and spend settings.

*Does my Life Sciences Verification Program (LSVP) access survive the move?*
Yes, it carries over. Your organization's approval stays in place on Team and Enterprise. On Enterprise, access still depends on the custom roles to which the program is assigned.

*Which LSVP use case applies in my chats?*
If your admin assigned you exactly one approved use case, it applies in Claude chats. If you have two or more, you choose one for each chat. High-risk use cases count toward that total, so one High-risk use case plus one other means that you choose. Your admin can tell you what you have.